**Prerequisites for advertising MCP primitives statically**

Variant enumeration and clear consumer contracts are examples of what a follow-on proposal should settle before tools, resources and prompts, the Model Context Protocol (MCP) primitives, can be advertised in a static discovery document. Skipping that groundwork could put dynamic servers at a disadvantage and lead clients to trust possibly wrong information. This reasoning explains why MCP Server Cards carry no primitives, and it is laid out in SEP-2127, created on 2026-01-21 and now Final.